A public library is moving its interlibrary-loan script from Ruby to PHP. The old script made Claude Opus 5.6 return loan requests in a fixed JSON shape, and the developer needs to know what to import and how the arguments are spelled.

The feature is structured outputs, which makes Claude's response follow a JSON schema. For a raw schema, the Claude PHP SDK uses two classes from the `Anthropic\Messages` namespace: `OutputConfig` and `JSONOutputFormat`. Named arguments on `messages->create()` are camelCase, so Ruby's `max_tokens` becomes `maxTokens` and `output_config` becomes `outputConfig`. A plain string such as `'claude-opus-5-6'` works for the model.

```php
use Anthropic\Messages\OutputConfig;
use Anthropic\Messages\JSONOutputFormat;

$client = new Client();

$schema = [
    'type' => 'object',
    'properties' => ['title' => ['type' => 'string']],
    'required' => ['title'],
    'additionalProperties' => false,
];

$message = $client->messages->create(
    maxTokens: 1024,
    messages: [['role' => 'user', 'content' => 'Extract the title: Please borrow Middlemarch for me.']],
    model: 'claude-opus-5-6',
    outputConfig: OutputConfig::with(format: JSONOutputFormat::with(schema: $schema)),
);
```